`retries_exhausted` on a `session.thread_status_idle` event affects which calls to answer after reconnecting to a Claude Managed Agents session with async tools (beta). If an idle thread's latest such event has `retries_exhausted`, drop each call that the thread made, because the server closes those calls when the thread next runs. Match the event to its thread by `session_thread_id`, which is `sessionThreadId` in Java, `sessionThreadID` in PHP, and `SessionThreadID` in C# and Go.